$50,000 and $25,000 are two thresholds for investigator financial disclosure: equity in the sponsor above $50,000, and significant payments of other sorts above $25,000 annually for services not directly related to the study. Two further items carry no dollar figure, namely compensation in which any payment depends on the study's outcome and a proprietary interest in the product (patent, trademark, copyright, licensing). Together they are the four disclosable financial interests as stated in the conflict of interest policy of Anthropic's clinical-trial-protocol skill, which generates preliminary protocols.